**I thought Claude's extra paid usage only covered the five-hour limit, and that hitting the weekly one locks you out until it resets. Is that so?**

No. With usage credits enabled on a paid Claude plan (Pro, Max or Ultra), the switch happens when any included limit is fully used. That can be a five-hour session limit, your weekly limit, or the separate Fable weekly limit on Max and Ultra. Your requests then move to pay-as-you-go pricing at standard API rates and keep working. They continue until you reach your monthly spend limit or your credit balance runs out while auto-reload is off. Auto-reload is the setting that buys more credits when your balance drops below a threshold you choose.